**Decision guide: which Claude Managed Agents feature answers which need**

This guide matches common needs to features that Anthropic described for Claude Managed Agents in the Claude changelog on August 19, 2026.

**You want to name the websites the agent is allowed to read.** Set `allowed_domains` on the agent's web tools. The parameter is available on both `web_search`, the web search tool, and `web_fetch`, the web fetch tool.

**You want to name the websites the agent is blocked from reading.** Set `blocked_domains`, which is available on the same two tools. The choice is made on the tool, and Anthropic's own example uses a different parameter on each one: `allowed_domains` on `web_search` and `blocked_domains` on `web_fetch`.

**Your session runs in a self-hosted sandbox and needs memory.** Attach a memory store to the session. The changelog states that sessions in a self-hosted sandbox can attach memory stores as well. The workers for Python, TypeScript, and Go handle the transfer: they download each attached store into the sandbox and sync changes back.

**You want the details behind a session's cost or activity.** Open the session in the Console session viewer and use its Inspector panel. The panel shows four kinds of information:

| If you are asking about | Look in the Inspector for |
|---|---|
| what the session spent | cost |
| the underlying event records | raw events |
| figures for an individual tool | per-tool statistics |
| what happened in an individual thread | per-thread activity |